Months after Claude started helping with outages in Slack, Beatrice, a Claude Tag admin at an insurance software firm on the Enterprise plan, gets two requests: give Claude a newly created repository, and raise the monthly cap on what the work costs.

Both concern Claude Tag on-call, available on the Team and Enterprise plans. After setup, the on-call is changed at `claude.ai/oncall`. Its connections, repositories, and skills make up its Access bundle, and outside setup two roles manage that bundle:

- **Owner:** edits the bundle in Give Claude access, sets per-channel access, and changes the monthly spend limit.
- **Claude Tag admin, on the Enterprise plan:** edits the bundle and sets per-channel access. This is a member whose custom role sets **Claude Tag Admin** to **Can manage**.

Beatrice adds the repository herself and passes the spend limit request to an Owner.